Testing a weekly Claude Managed Agents (beta) scheduled deployment does not require waiting for the cron schedule to fire. A session can be created on the spot, paused deployment or not, and the resulting run record shows `"manual"` in `trigger_context.type`. This is a manual run, available at `POST /v1/deployments/{deployment_id}/run`. The Python SDK lines below hold the schedule and then try the deployment:

```python
client.beta.deployments.pause(deployment.id)
client.beta.deployments.run(deployment.id)
```